Seeing `chat`, a value that begins with `permission_`, or `capability_access_all` among a role's actions means looking at the vocabulary of organization-level grants. The first is an example of a product-feature entitlement, the second is an admin-panel permission entitlement, and the third is one of two blanket capability-access modes, the other being `capability_access_all_ga`. In the Claude API, these are the `action` values of an RBAC Role Permission whose resource kind is `organization`. Claude Enterprise organizations alone can retrieve them, using the beta endpoint List RBAC Role Permissions.